**Managing custom agent skills through the Claude API**

*Custom agent skills: is there an endpoint for them? I guessed they'd be somewhere under `/v1/agents`.*

They have their own API and path. The Skills API, part of the Claude API, creates and manages custom agent skills at these endpoints under `https://api.anthropic.com`:

```
POST /v1/skills
GET /v1/skills
```

The path you guessed, `/v1/agents`, belongs to the Agents API, a beta API that defines reusable, versioned agent configurations for Claude Managed Agents. The Skills API is separate from it and is not one of the three beta agent APIs (Agents, Sessions and Environments). Use `/v1/skills` for your custom skills.